**Decision Guide: When the Zoom Plugin's Linux Live-Streaming Pattern Fits**

This guide covers the partner-built Zoom plugin for Claude, kept in the `partner-built/zoom-plugin` directory of Anthropic's GitHub repository anthropics/knowledge-work-plugins. The directory is installed as a local Claude plugin, and its slash workflows are implemented as skills under `skills/`.

**Is the Zoom product still undecided?** The `/start` workflow takes a Zoom app idea and routes it to the right product and build path.

**Is the project on the Zoom Video SDK for Linux, and must session media reach an outside stream?** That is the case addressed by the Live Streaming (Linux) example in the plugin's video-sdk skill. According to the skill, its pattern is meant for situations where captured session media has to be relayed to an external live-streaming destination.

**What does the work involve?** The example outlines a typical pattern in three steps, quoted here as written:

- "capture raw audio/video"
- "mux/encode as needed"
- "push to RTMP/WebRTC destination"

In the second step, mux (multiplex) refers to merging audio and video into a single stream, and encode refers to converting the media into a transmittable format. The example asks for this processing only as needed, between capture and delivery.

**Where can the media be sent?** The final step names two kinds of destination, RTMP and WebRTC, both of which are technologies for delivering live audio and video.

**Is an existing integration failing?** The plugin's `/debug-zoom` workflow is the one for triaging a broken Zoom integration.